The artifact list in a Claude organization data export (for Team and Enterprise Primary Owners) gives a link to each artifact. It can also carry details such as title, description, type, dates, view counts, and how many people each artifact is shared with. Deleted artifacts are not on the list. Legacy artifacts, meaning those made in a chat before September 16, 2026, are not on it either, although the text of a legacy artifact is usually in its chat.